An office manager named Tobias books meeting rooms by asking Claude through his company's MCP server. A spring workshop is coming, and every talk needs a room. His developers first think of building an MCP tool that fetches agendas, but with a tool, Claude is the one who decides when to call it.

Tobias already knows precisely which document Claude needs: the workshop agenda with each talk's start and end time. That makes an MCP resource the better fit, since a resource is data that a person picks and hands over directly. With the agenda added as a resource, he types `@` in Claude Code, selects it, and writes "Book a room for each talk." The agenda travels with the message, so Claude has every start and end time and can book the rooms.